**Do single calls and batches carry a kept `temperature` the same way?** We have a documented determinism requirement on `claude-sonnet-4-6`, we send API version `2023-06-01`, and we use both kinds of request with the `anthropic` Python SDK 1.x.

Your setting qualifies to stay (right API version, a model that accepts it, code that relies on it), but the mechanism differs. An ordinary call puts it in `extra_body`, whose contents are merged into the request JSON as-is:

```python
client.messages.create(..., model="claude-sonnet-4-6", extra_body={"temperature": 0.2})
```

For `messages.batches.create()`, leave `temperature` where it already is, in each request's `params` dict. The SDK forwards the key at runtime, although a type checker flags it. `top_p` and `top_k` follow the same split. Neither route helps on API version `2026-10-21`, which rejects all three.